A solar installer runs a recurring agent that drafts site proposals, and the finance lead asks for a three-dollar limit. She wants to know whether that figure covers all runs together, and whether it keeps the agent from doing damage.

In Claude Managed Agents (beta), a deployment budget applies the same cap to each session the deployment starts. A `max_list_cost.amount` of `"300"` (US cents, written as a string) gives every session its own $3 cap, measured at public list prices, so total spend grows with the number of runs. When a session reaches the cap, the session and each of its threads pause. In-progress requests can still complete and their tool calls still run, so spend can pass the cap.

The answer to her second question is no. A budget restricts spending only, and the agent's actions before the cap are unaffected. Tool selection and permission policies control those actions.